**If I hide the nested search blocks, does Claude lose what it found?**

*My pipeline never reads the raw results from dynamic filtering, but I'm nervous about removing anything.*

Claude reads the output of the code it ran, not those blocks, so dropping them changes only the API response that you receive. On `web_search_20260318` or later, configure the web search tool like this:

```json
{"type": "web_search_20260318", "name": "web_search", "response_inclusion": "excluded"}
```

With `"excluded"`, the nested `server_tool_use` and result block pairs are removed entirely whenever a completed code execution call in the same response consumed the result. The option suits agentic workflows that don't need the raw search content. Token usage stays the same, for the reason above. Results from direct calls or paused code execution calls are still returned in full.